**Q: My MCP server handled a request and everything went fine. What exactly should the success message look like, and can I skip any fields?**

Send a `JSONRPCResultResponse`, which is the Model Context Protocol (MCP) 2026-07-28 schema's type for a successful (non-error) response to a request. None of its three fields can be skipped:

```ts
interface JSONRPCResultResponse {
  jsonrpc: "2.0";
  id: RequestId;
  result: Result;
}
```

The `jsonrpc` field holds the fixed string `"2.0"`, `id` is a `RequestId`, and `result` is a `Result`. This type has no `error` field. A failure is reported with the other response type, `JSONRPCErrorResponse`, and the two together make up the `JSONRPCResponse` union.